**A colleague sent something, but nothing changed**

Priya, a paralegal, hears from a teammate that he has passed along his contract-review setup in Claude. She types "/" in chat and sees none of its skills.

What he shared is a Claude plugin, a package that bundles skills, connectors and sub-agents. On Team and Enterprise plans, a plugin shared by a colleague appears in the Shared with you section of the Plugins tab in Customize, labeled with the owner's name. It stays off until the recipient turns it on, which explains the missing skills.

Priya opens Customize in the left sidebar, goes to the Plugins tab and finds the plugin under Shared with you. She should review it before turning it on, as she would any plugin from outside Anthropic. Once it's on, its skills work the same way as those of any other installed plugin.